**Q: I'm moving the Claude Cookbook's scheduled repository reviewer to a new host. Which files does it need to keep so each run continues from the last review?**

Two local files have to survive between cycles. `scheduled_review.py`, the Python Claude Agent SDK script from the recipe published August 26, 2026, resumes only when both are present:

- `.last_review_session`, the session file that the script keeps beside itself in its service directory (the folder it runs from, such as `/srv/reviewer`).
- The session transcript, which the SDK writes under `~/.claude/projects/`. If you set `CLAUDE_CONFIG_DIR`, the transcript goes under the `projects/` directory inside that location instead.

For this reason the reviewer belongs on a persistent host. When `.last_review_session` is absent, the script reviews cold, meaning it does a full baseline review and doesn't resume.